**What Windsor.ai for Social Media covers**

Windsor.ai for Social Media is a plugin listed in the Claude marketplace. It lets a user publish and manage organic social media from inside Claude, with the work carried out through Windsor.ai. Organic social means a brand's unpaid posts and the interactions around them, as opposed to paid advertising.

The plugin's marketplace listing describes three broad kinds of work: publishing, managing conversations and business details, and reporting. Instagram receives the widest range of publishing formats. The listing says the plugin can publish Reels, which are Instagram's short videos, along with image posts, carousel posts that hold several items in one post, and stories.

Instagram also gets the fullest set of moderation actions. According to the listing, a user can reply to an Instagram comment, hide it or delete it. Engagement on other networks is described more narrowly: on Threads the plugin answers replies, and on Google it replies to reviews.

Reporting closes the loop. The listing names reach, views, engagement, follower growth and Reels watch time among the metrics that the plugin reports on. A person who publishes a Reel through the plugin and then handles its comments can therefore ask in Claude about Reels watch time as well, since that metric is one the listing names directly.